When a web search in the Claude API's beta Messages endpoint yields an error in place of an array of results, the cause is given as one of six codes: `too_many_requests`, `max_uses_exceeded`, `query_too_long`, `request_too_large`, `invalid_tool_input` or `unavailable`. The code sits in the `error_code` field of an object marked `type: "web_search_tool_result_error"`. That object, `BetaWebSearchToolRequestErrorObject`, fills the `content` of the `web_search_tool_result` block.

```json
{"type": "web_search_tool_result_error", "error_code": "max_uses_exceeded"}
```